`nda-review`, the skill that triages inbound non-disclosure agreements in the commercial-legal plugin of Anthropic's claude-for-legal repository, does not ship with default positions on NDA terms. Its stated reason is that "the law, the market, and each team's risk tolerance vary too much for hardcoded defaults to be safe." The positions that make an NDA GREEN, YELLOW or RED come instead from the team's own playbook in the plugin's CLAUDE.md config.